**Q: Python, Claude API. Which part of the response do I put into my conversation history?**

Save `response.content`. It is Claude's whole reply, so storing it in your list of messages captures every block. Blocks are the pieces that a reply comes in, and the two common kinds are thinking blocks (Claude's thinking before the answer) and text blocks (the answer).

Saving only the answer text would drop the thinking blocks, which Claude can build on when your app sends them back with the next message. Store `response.content` exactly as Claude sent it, including blocks that look empty. With Claude Opus 5.6, thinking blocks look empty by default yet still contain the full thinking in encrypted form.